**Running MCP tools on Fable, Mythos, or other non-4-series models**

Agents on `claude-mythos-preview`, `claude-mythos-5`, `claude-mythos-5-1`, or `claude-mythos-5-2` can use Model Context Protocol (MCP) servers, and so can agents on `claude-fable-5`, `claude-fable-5-1`, or `claude-fable-5-2`. The same holds for `claude-haiku-5-5`, for `claude-sonnet-5`, `claude-sonnet-5-5`, and `claude-sonnet-5-6`, and for `claude-opus-5`, `claude-opus-5-5`, and `claude-opus-5-6`. All of these IDs are supported by the MCP connector in Claude Managed Agents (beta), in addition to several Claude 4-series models.